**Do both Google Cloud options match for browser use?**

*We can get Claude on Google Cloud either Anthropic managed or Google managed. Does the choice change which models support the browser tool?*

It makes no difference here. Both Claude Models on Google Cloud offerings support the browser use tool (`browser_toolset_20260801`) through the Messages API on the same 14 models as the Claude API and Microsoft Foundry (hosted on Anthropic):

- Claude Fable 5.2, 5.1, and 5
- Claude Mythos 5.2, 5.1, and 5
- Claude Opus 5.6, 5.5, 5, and 4.8
- Claude Sonnet 5.6, 5.5, and 5
- Claude Haiku 5.5

Other platforms, including Amazon Bedrock and Microsoft Foundry (hosted on Azure), have lists of their own.